**Q: I assume that once our repo is connected, `/debug` in Anthropic's Engineering plugin is meant to check whether a particular commit lines up with the bug. Have I got that right?**

You have. When a source control tool is connected, the `/debug` skill instructs Claude to identify recent commits and PRs (pull requests) that touched the affected code paths. It then has Claude check whether the issue correlates with a specific change. In the skill file, part of Anthropic's knowledge-work-plugins repository, the tool is written as the placeholder `~~source control`. Both instructions are conditional on that connection. Without it, you can tell Claude yourself what changed recently, which is one of the inputs the skill lists as helpful.